# Decision Guide: Four Choices When Porting to the Claude Agent SDK

A Python application moving from the OpenAI Agents SDK to the Claude Agent SDK meets several points where two options exist.

**1. Should an LLM or Python code route between agents?**
An OpenAI handoff calls `transfer_to_specialist`, after which the specialist owns the conversation and the first agent's role has ended. A Claude orchestrator works otherwise: it delegates to a subagent with the `Agent` tool, gets the result back and stays in charge.
- For a pure router (triage to specialist), use subagents, because the difference is small.
- When the first agent must never run again after the second takes over, consider a thin Python dispatcher in place of LLM-decided routing.

**2. Where should subagents be defined?**
- For interactive work in the Claude Code CLI, `.claude/agents/*.md` files are the filesystem-based path.
- For an SDK application shipped as code, the `agents=` parameter of `ClaudeAgentOptions` is the natural fit because it does not depend on the filesystem.

**3. How should guardrails run?**
A guardrail is a check that can reject an input or an output.
- Plain functions called before and after the agent loop keep the rejection flow in the application's own code rather than a framework's.
- The `UserPromptSubmit` hook is the alternative when the input check should be registered on the options.

**4. How long must a conversation last?**
- If it only needs to live as long as the process, keep one `ClaudeSDKClient` open and call `.query()` again. History is held in memory and does not need to be re-sent.
- If it must survive a restart, store `ResultMessage.session_id` and pass `resume=session_id` in `ClaudeAgentOptions` on the next run. The transcript is written to the local filesystem, so it is durable across restarts but not across machines.